**Why did my YouTube embed and some images vanish after I moved a Claude Design project to Claude, while Loom still plays?**

In projects moved from standalone Claude Design, videos embedded with the Google Drive, Vimeo or Loom player can play on the page for people signed in to Claude who can open the video. Other embeds, such as YouTube videos or Google Slides, don't; in most cases a link appears and opens them in a new tab. With the HIPAA-ready configuration, no videos from other websites play on the page, though uploaded videos aren't affected.

Pictures linked from other websites don't show, so add them to the project. Video files up to 32 MB move with it.